**Why many connectors can crowd a Claude chat**

Room in a Claude chat can shrink as more outside services are switched on. The cause lies in how Claude acts inside a service such as a calendar: it uses a set of defined actions, like running a calendar search. Those actions are called tools, and they are supplied by a connector, the link between Claude and the service. A person with many connectors turned on may find that the tools occupy more of the chat than they would with only a few.